An engineer at a fitness coaching service removes the custom caps from a Claude workspace through a script. The reply comes back with an empty `limits` list, and her check flags it as a failure.

In the Rate Limits API, part of the Admin API, that reply is expected. A `POST` to `/v1/organizations/workspaces/{workspace_id}/rate_limits/{rate_limit_id}` returns the group's entry, shaped like one item of the workspace list endpoint's `data`, with `type` set to `workspace_rate_limit`. Its `limits` holds only the overrides, the workspace's own stored values, that exist on the group after the change.

A cleared limiter type isn't listed, and `limits` is empty when no override remains. Had she kept a `requests_per_minute` override, that item would appear. Her check should confirm that cleared types are absent. Workspace limit updates aren't available on Claude Platform on AWS.